After a Claude Enterprise organization creates an RBAC Group with `POST /v1/organizations/rbac_groups`, the Claude API answers with an object representing the new group. The type of that object is `BetaRBACGroup`. Developers looking for this endpoint in the Claude API reference find it among the beta organization endpoints, under the title Create RBAC Group. Organizations outside Claude Enterprise cannot call it.